# Questions and answers about linked cloud accounts for Claude

**What does Anthropic's Verification Portal let me link?**

You have three options: an AWS account, a Google Cloud project, or an Azure subscription. Once you've proved that you administer one, it becomes a linked cloud account, and programs that your Anthropic organization is approved for can apply there. Which Claude platforms the link reaches depends on which of the three you chose.

**We call Claude through Amazon Bedrock and Claude Platform on AWS. Are both covered?**

Yes, when both are in the same AWS account. Those are the two platforms that an AWS account link covers. If Claude Platform on AWS was set up after the account was linked, a refresh in the portal links its new Claude Platform organization to yours, and you can't reverse that yourself. To get Enterprise Frontier Safeguards (EFS) or zero data retention (ZDR) on Amazon Bedrock, start the link from AWS instead.

**How far does an Azure link reach?**

An Azure subscription link covers Claude in Microsoft Foundry and no other platform.

**Should every company on Foundry link its own subscription?**

No. A company whose customers use Claude through its product on Claude in Microsoft Foundry leaves the subscription unlinked and works with its Anthropic account team, which links the Foundry organization.

**Does a covered platform automatically get every program?**

It doesn't. Your organization needs approval for each program, and linking can't bring a program to a platform where it isn't offered. For the Cyber Verification Program, the Claude Help Center lists the platforms that offer it.

**Can I remove a link that I made by mistake?**

Only Anthropic can unlink an account or move it to a different organization. You can, however, later remove the read access that you granted for verification.